Four charts illustrate a company's growth prospects in an equity research initiation report built from Anthropic's template: a waterfall that bridges revenue by its drivers, a line chart of how market share evolves, a timeline of the product roadmap, and a map with a timeline for geographic expansion. They belong on pages 18-20, under the heading Growth Outlook. This assignment comes from `report-template.md`, a file of the initiating-coverage skill in the equity-research plugin of the anthropics/financial-services repository on GitHub.